Technicians using an appliance-repair helper get torque values and part numbers pulled from service manuals as JSON. They ask to see which passage each value came from. The developer switches on passage references in the existing request, and every call now fails with a 400 error.

Two Claude API features are colliding. The request already uses JSON outputs, where `output_config.format` holds a schema that the response must follow. The new setting is citations, which work by interleaving citation blocks with the text of the response. That interleaving conflicts with strict JSON schema constraints, so the two features are incompatible, and the API rejects a request that enables citations alongside `output_config.format`.

Editing the schema or retrying won't clear the error. Each request must use one feature or the other: remove citations to get schema-shaped JSON back, or remove `output_config.format` from a request where citations are enabled.